An IT support technician at a logistics company gets a ticket from a dispatcher: the Claude app on his Android phone seems to lack the latest features, and he has been hunting through menus inside the app for a way to refresh it. The technician wants to send him to the right place.

That place is the Google Play Store app. A manual update of Claude for Android is done there, and the steps that the Claude Help Center gives are Google's own instructions. The technician writes back with the route: open the Google Play Store app, tap the profile icon at the top right, tap "Manage apps & device," tap "See details" under Updates available, and tap "Update" next to Claude for Android.